**Background command notifications and TaskStop results**

Background command notifications and TaskStop results in Claude Code show Claude a shortened form of long commands, starting with version 2.1.321. When a command is over 1,000 characters, Claude is shown only its start and its end. According to the changelog, this change saves context.